A product manager at a company that ships a mail gateway hopes a recent security report proves the software follows its protocol standard, so he can tell a customer so. The report came from the Early Reachability Audit, stage 2 of the attack-surface-analysis skill in the Claude Security plugin for Claude Code.

The report cannot support that claim. The audit checks reachability ordering, not protocol conformance. It compares when input is processed against when it is permitted, and it makes no broader compliance claims. For each message or input type, it sets the earliest state at which the implementation processes the message against the earliest state at which the required ordering allows it, and every gap is a finding. A message rejected at dispatch before its body is touched counts as correctly gated. The manager can cite the report for message ordering only.